Developers looking for where to send a request that creates a federation resource on Claude Platform will find it under the path prefix that other Admin API calls use, `/v1/organizations`. The Workload Identity Federation (WIF) endpoints live there and accept an OAuth bearer token carrying the `org:admin` scope. Three resource types can be created and managed through them in code: the service account, the federation issuer and the federation rule.